**Cost of the scheduled repository reviewer**

The Claude Cookbook scheduled repository reviewer notebook, which uses the Python Claude Agent SDK with an Anthropic API key, typically costs about a dime in API usage for a full pass of its live runs. Runs of the companion script, `scheduled_review.py`, come to a similar amount. The figure is a typical one rather than a fixed price, and the actual cost of any given run is printed in that run's summary line.